**My agent installed a different Playwright release in the cloud sandbox and now no browser is found. What went wrong?**

The extra install is the cause. A Claude Managed Agents (beta) `cloud` sandbox ships Playwright for Python and for Node.js together with Chromium, the browser those packages use. Another Playwright version looks for a browser build that is not present in the sandbox.

Have the agent use the pre-installed packages instead. They need no configuration, because the sandbox sets `PLAYWRIGHT_BROWSERS_PATH` to `/opt/pw-browsers`, where they find Chromium. On the Python side, run scripts with `python3`, since that is the interpreter the Playwright package is installed for. This setup is specific to `cloud` environments; self-hosted sandboxes have whatever your worker provides.